Noor administers Claude Desktop for a school district's office staff in a third-party (3P) deployment. Her help desk is small, and she would rather not support the interactive pages that Claude has been saving on people's computers.

Those pages are live artifacts, and Claude Desktop v18.57950.1 (2026-12-08) added the 3P key `liveArtifactsEnabled` to control them. If the key is unset, live artifacts are on, so leaving the configuration alone keeps them available. Setting `liveArtifactsEnabled` to `false` turns them off. The setting also affects pages that people already have: existing live artifacts then show only as a saved picture. Noor should tell staff who rely on one of those pages before she sets the key to `false`, because they will see a picture in place of the interactive version.